Once another model has taken over a refused turn, the conversation carries a `fallback` block and may go on for more requests. Those later Claude API requests have two obligations under Resumable Messages, which is in beta. They return each complete block unchanged, and they continue to include the feature's beta header. The header value to keep sending after the fallback is `resumption-2026-10-08`.